`request.method`, `request.url` and `response.status_code` are attributes that an Anthropic Python SDK middleware function can read. The first two belong to the outgoing request and are available before it is forwarded. The third belongs to the object returned by `call_next(request)`, the call that passes the request to the next handler. The middleware finishes by returning that response or a replacement for it.

```python
def logging_middleware(request, call_next):
    print(f"-> {request.method} {request.url}")
    response = call_next(request)
    print(f"<- {response.status_code}")
    return response
```